**A new gateway hint header from Claude Code 2.1.327**

Where managed settings turn on Claude Code's gateway hint headers with `CLAUDE_CODE_GATEWAY_HINT_HEADERS=1`, the set of headers grew by one in the November 17, 2026 release, version 2.1.327. Managed settings that had already set the variable were covered too, so an existing configuration was enough to send it. The added header is named `x-claude-code-managed-settings-checksum`.